A draft that shows [DATE OF PRIOR MEETING] in its approval of previous minutes is one where the date was not available from the board calendar. That calendar is kept in the plugin's configuration file, `~/.claude/plugins/config/claude-for-legal/corporate-legal/CLAUDE.md`, and Claude is directed to pull the date from it when it can. The bracketed fallback and the calendar lookup are both specified by board-minutes, a skill in the corporate-legal plugin of Anthropic's claude-for-legal GitHub repository.